**What `ant` prints when `--format` is omitted**

`--format` is optional in the `ant` CLI for the Claude API, and what happens without it depends on the command and the destination:

| Command | Default output |
| --- | --- |
| Creates or modifies a resource | `auto` (indented JSON) |
| List or retrieve, writing to a terminal | Interactive explorer |
| List or retrieve, piped | Indented JSON |

The interactive explorer is a terminal interface for folding and searching a response. Passing `--format` replaces whichever default would otherwise apply.